Getting a comprehensive ratio analysis takes the word "all" in place of a list of specific ratios. That choice is the middle step of three. It follows supplying financial statement data (income statement, balance sheet, cash flow) and precedes the result, which is a set of calculated ratios with industry-standard interpretations. The steps, labeled Input Data, Select Ratios and Interpretation, describe how to use analyzing-financial-statements, a custom skill for Claude in Anthropic's claude-cookbooks GitHub repository.